A government agency that sees a business check request in the Verification Portal should hold off and first ask its account team or Anthropic support. State-linked applicants for Enterprise Frontier Safeguards (beta) have another point to check. Funds, enterprises, and labs under government ownership or control, along with any separate legal entity, don't get the allowance that public bodies have, so they must fill in their registration details.